**Older bare sessions that behaved more like normal ones**

Three behaviors marked older builds of Claude Code running with `--bare`: background tasks remained usable, all bare sessions included system reminders (the notes added alongside prompts and tool results), and interactive bare sessions connected the same MCP servers as a regular session. Bare mode's session limits were only partly enforced at that point. The behaviors belonged to versions released before v2.1.286.